# Review: a nightly issue-labeling task with too much access

A teammate drafted a Claude Code cloud scheduled task (formerly a routine; research preview) to label new issues each night and post a summary to Slack. The draft settings:

- Repositories: the app repository plus four unrelated ones
- Cloud environment: Anthropic-hosted, with an API key saved as an environment variable
- Connectors: left as they were

**Comment 1: scope.** A task's reach comes from its selected repositories, from the network access and variables of its environment, and from its included connectors. All three should match the job. This one needs only the app repository, so drop the other four.

**Comment 2: the API key.** Anyone who uses a cloud environment can see its environment variables. In an Anthropic-hosted environment, a key for an API that Claude calls during a run belongs in a network secret. Certain requests never receive a secret, so confirm that this call is not one of them before relying on it.

**Comment 3: connectors.** An untouched list does not mean an empty list. A new task includes every MCP connector you have connected, and Claude can use an included connector during a run for writes as well as reads. Expand **Advanced settings**, open the **Connectors** tab, and remove everything except the issue tracker and Slack.

**Comment 4: identity.** The task is tied to the individual claude.ai account of the person who creates it, and its runs count toward that account's usage and limits. The nightly Slack summary will be sent from that person's linked Slack account, any Linear tickets will use their linked Linear account, and commits or pull requests will show their GitHub user.